# Troubleshooting: SSH session fails because the installer doesn't include the programs

**Applies to:** Claude Desktop on third-party (3P), installed with the offline installer, on a network that blocks `downloads.claude.ai`.

**Symptom:** A user starts an SSH remote session, and it fails with a message saying that the installer doesn't include the programs.

**Cause:** The host runs macOS or Windows. Claude Desktop puts two programs on an SSH host, the remote server and the Claude Code engine. The offline installer ships neither of them for macOS or Windows hosts, and with `downloads.claude.ai` blocked, the session can't be set up.

**Fix:** Connect to a Linux host. Where `downloads.claude.ai` is blocked, tell users to connect to Linux hosts only. For a Linux host, the offline installer removes the dependency on `downloads.claude.ai` at both ends: the user's device doesn't have to reach it during setup, and neither does the host.

**Check the host's outbound access too:** Moving to Linux doesn't free the host from every network requirement. The offline installer supplies the two programs, but the host must still be able to reach:

1. Your organization's inference endpoint, which serves the model requests. This requirement always holds.
2. Your OTLP collector, if the deployment has one configured.

A Linux host on a segment with no route to the inference endpoint doesn't meet the requirements for a session, even though both programs come from the offline package. Confirm these routes from the host itself, not only from the user's device.